**Q: How often do pauses have to happen before the 1-hour prompt cache beats the 5-minute one?**

Roughly 3% of turns, in Anthropic's measurement on a 20-issue triage job over the Messages API. The turns that count are those preceded by a pause long enough to outlast the 5-minute cache. The break-even share came out at about 3.3% on Claude Sonnet 5, between 3.1% and 3.2% on Claude Opus 5.5, and about 3.1% on Claude Sonnet 5.5. Each figure is the median of per-session break-even shares, computed from turn-by-turn context sizes. To apply it, count the gaps between your own requests and compare the share of long ones with the figure for your model.